When the amount of one member's Claude Code spend limit changes, Anthropic's Compliance API reports the new threshold in USD cents. A limit changed to $200 would therefore show up in `GET /v1/compliance/activities` with these fields among others:

```json
{
  "type": "workspace_member_spend_limit_updated",
  "new_limit_usd": 20000
}
```

Divide `new_limit_usd` by 100 to get dollars. That field is optional, as are `account_id`, `spend_limit_id` and `workspace_id`, which belong to the same `workspace_member_spend_limit_updated` activity.